**Training-time robustness**

Training-time robustness is the first layer of Anthropic's prompt injection defense for Claude's computer and browser use. Anthropic uses reinforcement learning to build resistance directly into the model. During training, Claude is exposed to injected content embedded in simulated web pages and application UIs, and it is rewarded when it correctly identifies malicious instructions and refuses to follow them. Anthropic's May 2026 best-practices article, written for the Claude 4.6 family and Claude Opus 4.7, says this makes the model itself the first line of defense.